**Two things came up at our MCP Working Group meeting: we'd like to take on a neighboring topic, and someone wants to become a member. Can we just agree on both among ourselves?**

They follow different routes in the example authority table of SEP-2149, the Final process proposal on MCP group governance created 2025-01-15. Expanding a Working Group's (WG's) scope requires Core Maintainer approval, so agreement inside the group is not enough for the new topic. WG Member approval is handled by WG Member sponsors.

That table is an illustration, so confirm the entries in your own charter's "Authority & Decision Rights" section. The membership criteria themselves are in the SEP's governance rules, Section 1.3.